**Which Claude models can I use with automatic, threshold-based compaction?**

Threshold compaction (beta, header `compact-2026-01-12`) summarizes older context once input tokens reach a set threshold. These model IDs support it:

* Fable: `claude-fable-5-2`, `claude-fable-5-1`, `claude-fable-5`
* Mythos: `claude-mythos-5-2`, `claude-mythos-5-1`, `claude-mythos-5`, `claude-mythos-preview`
* Opus: `claude-opus-5-6`, `claude-opus-5-5`, `claude-opus-5`, `claude-opus-4-8`, `claude-opus-4-7`, `claude-opus-4-6`
* Sonnet: `claude-sonnet-5-6`, `claude-sonnet-5-5`, `claude-sonnet-5`, `claude-sonnet-4-6`
* Haiku: `claude-haiku-5-5`, `claude-haiku-4-5-20251001`

Support therefore spans five model families. Check your exact ID against this list before adding the `compact_20260112` edit to a Messages API request.